**Q: I'm new to Claude and a bit nervous after the Haiku 4.5 change. Can I save my own copy of my conversations?**

Yes. You can export your Claude data at any time, and that gives you a way to keep a copy of your chats, including the ones you had with Claude Haiku 4.5.

An export isn't needed to rescue them, though. When Anthropic removed Haiku 4.5 from the model selector on October 29, 2026 (in chat, Claude Cowork, and Claude Design on the Free, Pro, and Max plans), nothing was deleted, and those chats are still in your account. If you continue one after that date, Claude responds using Claude Haiku 5.5.